A game studio's release script asks for build "1.5.0" of its level-design plugin and gets a `400`. After a teammate pastes in an ID copied from another plugin, the error becomes a `404`. Both responses come from how the Claude Enterprise Plugins API reads `{version}` in paths such as `GET /v1/organizations/plugins/{plugin_id}/versions/{version}`.

The path expects a plugin version ID, which starts with `pluginver_`. A value without that prefix returns `400`, and "1.5.0" is a `manifest_version`, not an ID. The only exception is the literal `latest`, on endpoints that accept it: getting a version does, while downloading a version's files does not. A value that carries the prefix but names no version of that particular plugin returns `404`.

To fix the script, list `GET /v1/organizations/plugins/{plugin_id}/versions` for the right plugin, find the item with the wanted `manifest_version`, and send its `id`.